**Q: A coworker keeps mentioning "Claude plugins." Is that like a browser extension I have to code?**

No. A Claude plugin is a group of files that can teach Claude how to do a specific job. The files capture your team's methodology, its workflows and its tool connections.

Three kinds of components can go inside. Skills hold knowledge and workflows, connectors link Claude to your tools, and sub-agents are specialized helpers for complex tasks. You don't have to decide the mix yourself: you describe the job, and Claude assembles the right combination from that description. Plugins are available on every paid plan, namely Pro, Max, Ultra, Team and Enterprise.